**Call-level logging in agentic evals**

Call-level logging means an agentic eval records tokens, cost and timing for every model call and every tool call, in addition to totals for the episode (one full run of the agent on a case). Episode totals alone blend everything together, leaving a slow tool indistinguishable from a slow model. With call-level data, the time and spend of a Claude agent can be assigned to the step that caused them.